Unlevered free cash flow (FCF), in the Task 3 valuation workflow of the initiating-coverage skill in Anthropic's anthropics/financial-services repository, is extracted from the DCF Inputs tab of the Task 2 financial model for each year from 2025E to 2029E. The build starts from EBIT, taxes it to reach NOPAT (net operating profit after tax), adds depreciation and amortization, and subtracts capital expenditure and the change in net working capital:

```
EBIT
× (1 - Tax Rate)
= NOPAT
+ D&A
- CapEx
- Chg in NWC
= Unlevered FCF
```